The `/customer-research` skill, which belongs to Anthropic's customer-support plugin and handles multi-source research on customer questions, instructs Claude: "Always assign and communicate a confidence level". It defines four levels for a research answer: High, Medium, Low, and Unable to Determine. The instruction has two parts, since Claude must both pick a level and state it along with the answer.